A market-news briefing agent declares web search, and its developer wants to resend captured requests without triggering new searches. She is testing preserved thinking on Claude Fable 5.2, where the Claude API compares the top-level `system` prompt, the set of `tools` and the earlier messages against the record in each `thinking` block's `signature`. She fears that any change to the request will register as a break and spoil the test.

One field is safe to change. `tool_choice` lies outside the compared prefix, so setting it to `none` causes no break. With that setting, no tool can be called during the replay, whether it is a server-side tool such as web search or one of the app's own. The tool definitions stay in the request exactly as captured.

The replay script `drop_block_probe.py` sets `tool_choice` to `none` on every request that declares tools.